**Why the reply ended without an answer**

Diego is building a delivery-tracking assistant on the Claude API and has given Claude a function for looking up parcels. A customer asks where a package is, and the response arrives with no location in it. He suspects that the output was cut off.

The field to check is `stop_reason`, which reports why the response ended. As the Claude Cookbook's Retrieval Augmented Generation guide (July 2, 2024) records in its reference answers, a `stop_reason` of "tool_use" means Claude has determined that a tool is needed for the query and has constructed a tool use request. Diego's response is therefore Claude asking for the parcel lookup to be run. His application should take the tool name and input from that request, execute the code client-side, and send the result back to Claude.